**Q: New to Claude tool use here. Do I have to parse the reply text to work out that Claude wants my function called?**

You don't parse text for this. A Claude API response has a `content` list of typed blocks, and a request to run a client-side tool arrives as a block of type `tool_use`. Anthropic's Python support chatbot example, which runs on `claude-opus-5-6`, checks the last block of the response returned by `messages.create`:

```python
if response_message.content[-1].type == "tool_use":
    tool_use = response_message.content[-1]
    func_name = tool_use.name
    func_params = tool_use.input
    tool_use_id = tool_use.id
```

Three fields matter. `name` is the function to run, `input` holds the arguments that Claude chose, and `id` is the tool use ID. Keep the ID, because the `tool_result` that you send back refers to it through `tool_use_id`.